**Deprecated and current entries for Revenue Accelerator scopes**

Two rows per endpoint is the usual layout for Zoom Revenue Accelerator's Accounts and Conversations tables in `granular-scopes.md`, a file of the partner-built Zoom plugin for Claude. One row carries the [Deprecated] label and the other is current, and their OAuth scopes usually match. In one case they diverge: the deprecated row has the first pair below and the current row has the second. That endpoint is "Add new comments to the conversation".

```
zra:write:conversation_comment        zra:write:conversation_comment:admin
zra:read:list_conversation_comments   zra:read:list_conversation_comments:admin
```